Finishing the setup of a connector started from the terminal happens on claude.ai. Claude Code usually gets the user there by opening claude.ai in the browser, or it prints a link for the user to follow. This handoff comes after running `claude mcp add --web`, the command that the Dec 3, 2026 claude.com changelog introduced for adding a remote MCP server to a claude.ai account as a connector.